When a Claude Messages API call comes back with a 429 for exceeding a rate limit, two parts of the response guide the next step. The error describes the limit that was crossed, and the `retry-after` header, when there is one, gives the seconds to wait before a retry. The limit in question is one of three set per model class: RPM (requests per minute), ITPM (input tokens per minute), or OTPM (output tokens per minute).